**Q: I've always understood that a tool loop resends the full message history on each request. Is that what the TypeScript SDK's tool runner does?**

Not by default. The beta tool runner in the Anthropic TypeScript SDK keeps its conversation in a message thread unless told otherwise. To have it send the whole history with every request, pass `thread: false` when you create it:

```ts
const runner = anthropic.beta.messages.toolRunner({
  model: 'claude-sonnet-5-6',
  max_tokens: 1000,
  thread: false,
  messages: [{ role: 'user', content: 'What is the weather in San Francisco, CA?' }],
  tools: [weatherTool],
});
```

`weatherTool` stands for a tool you defined. The parameter is typed `thread?: false`, so you either omit it to keep the thread or set it to `false`. The choice also affects updates: `setMessagesParams()` can change `system` and `tools` during a run only on a runner created with `thread: false`.